`shared/evals/report/runner-scaffold.mjs` is the eval runner template that comes with the Claude API skill's `/claude-api build-eval` workflow, which builds evals for Claude-powered applications. It is meant for projects that have no eval runner yet. Using it takes three steps: copy the file into the project's repository, write the bodies of its `loadCases`, `runCase` and `gradeCase` functions, and execute it with `node` or `bun`, whichever is on PATH. A project that already has a runner keeps its own.